Everything at a weather-data startup ships through Argo CD, including the MCP tunnel that lets Claude Enterprise reach its forecast server. A developer needs the fingerprint of the install's certificate authority (CA) and finds no Argo CD version of the command.

Installs made with Argo CD or `kubectl apply` (including Kustomize) follow the Helm instructions wherever their tool has none of its own. On release 3.0.0 or later, the Helm command reads `ca.crt` from the `mcp-tunnel` secret in the `mcp-tunnel` namespace:

```bash
kubectl -n mcp-tunnel get secret mcp-tunnel -o jsonpath='{.data.ca\.crt}' | base64 -d |
  openssl x509 -noout -fingerprint -sha256 | cut -d= -f2 | tr -d : | tr A-F a-f
```

Another install name, if used, replaces `mcp-tunnel`. The exception is an install with your own server certificate, which is fingerprinted from the `ca.crt` of the CA that signed its deployed `tls.crt`.